**`parentSettingsBehavior` when creating first-time managed settings**

`parentSettingsBehavior` must be set to `"merge"` when an administrator adds `disableRemotePreviewScripts` (which stops scripts in SSH and WSL HTML previews) to a computer running Claude Desktop that has no Claude Code managed settings yet.

```json
{
  "disableRemotePreviewScripts": true,
  "parentSettingsBehavior": "merge"
}
```

Desktop hands its own policy to Claude Code, and once managed settings exist, Claude Code ignores that policy unless the value is `"merge"`. On Windows, creating a managed settings file also takes WSL sessions away from users until the administrator allows them.